# Managed configuration keys added in Claude Desktop v4.4212.0 and v4.16336.0

Administrators deliver Claude Desktop's managed configuration in two notations. An MDM key name is used for plist or registry deployment through device management. An equivalent JSON shape is used for a local configuration file or for remote configuration served by a bootstrap server. The names in the two notations do not always match.

Release v4.4212.0 (2026-10-29) introduced three keys. `skillScanningEnabled`, a boolean marked Beta, covers scanning user-created skills. `projectsEnabled`, also a boolean, is the "Allow projects" setting. Both sit under `"workspace"` in JSON. The third key, `sessionStatusLine` (Status line), is an object under `"appearance"` with a `command` string.

Release v4.16336.0 (2026-11-03) added two more. `inferenceGatewayAutoModeServerChecks` is a boolean described as "Server-side Auto mode checks", and its JSON name is shorter: `autoModeServerChecks` inside `"inference"`. `deploymentMode` is an enum with the values `any`, `3p` and `1p`, placed under `"authentication"`.

The five keys have these JSON shapes:

```json
{
  "workspace": {
    "skillScanningEnabled": "<boolean>",
    "projectsEnabled": "<boolean>"
  },
  "appearance": {
    "sessionStatusLine": {
      "command": "<string>"
    }
  },
  "inference": {
    "autoModeServerChecks": "<boolean>"
  },
  "authentication": {
    "deploymentMode": "<any|3p|1p>"
  }
}
```

One of them has a delivery restriction. Claude Desktop takes `deploymentMode` only from device management or from a local configuration file. The JSON shape works in a local file, but when a bootstrap server serves the value, the app ignores it.